**Decision Guide: Connecting Tools and Customizing the Small Business Plugin**

Connectors link outside tools to Claude. This guide covers the choices that a user of Anthropic's Small Business plugin faces about connectors and customization.

**If the plugin was just installed,** say "get me started". The setup takes 15 minutes. In that time it connects the first two tools, completes one real run to prove value, learns the business, and captures the brand so that every report uses the business's colors.

**If no tool is connected,** work can go ahead anyway. All skills still function from plain conversation, an uploaded PDF, a pasted email or a CSV export. Connectors add depth and are never mandatory.

**If one tool shows two entries,** either entry will do. A tool connected before installation may appear under the user's own connectors and again on the plugin's Connectors tab. It is a single tool, the plugin uses whichever entry is authorized, and connecting both is never needed.

**If a tool has no official connector,** say "Connect to my ERP", the example request for connecting such a tool.

**If the same task keeps recurring,** say "Automate this", which turns the repeated task into a named skill.

**If pages should carry the business's look,** say "Update my brand". One link is enough to put the colors and logo on every page.

The plugin's group for setup and building, called Setup & building, has five skills: smb-onboard, smb-router, brand-style, build-agent and build-connector.